**I'm writing the parser for our Claude API Workspace member lookup. What shape comes back?**

Get Workspace Member (`GET /v1/organizations/workspaces/{workspace_id}/members/{user_id}`) returns a `WorkspaceMember` object. Anthropic's example 200 response is a flat JSON object with four fields: `type`, `user_id`, `workspace_id` and `workspace_role`.

```json
{
  "type": "workspace_member",
  "user_id": "user_01WxYzAbCdEfGhJkMnPqRsTu",
  "workspace_id": "wrkspc_01AbCdEfGhJkLmNpQrStUvWx",
  "workspace_role": "workspace_admin"
}
```

All four values are strings in that example. `type` names the kind of object, the two ID fields identify the User and the Workspace, and `workspace_role` gives the user's role in that Workspace.